# `docket-watcher` from Deployment to Output: A Sequence

The `docket-watcher` template in Anthropic's repository anthropics/claude-for-legal is the Claude Managed Agent counterpart of the litigation-legal plugin. It follows court dockets (Trellis, CourtListener) for new filings, deadlines and deliverables. Its use can be laid out in four stages.

**Stage one: preparation.** Like every template in `managed-agent-cookbooks`, it comes with a `steering-examples.json` file and its own README, which describes the agent's security tier and handoffs.

**Stage two: deployment.** From the cookbooks directory, the platform team runs the deploy script with the template's slug:

```
../scripts/deploy-managed-agent.sh <slug>
```

The script does three things: it uploads skills, creates the leaf workers, and calls `POST /v1/agents` with the resolved config. For this template the leaf workers are docket-reader, deadline-mapper and tracker-writer.

**Stage three: steering.** A steering event is the instruction sent to the agent's session. This one names a case, a court and a matter:

```
Watch docket <case-id> in <court>, matter <matter-id>
```

**Stage four: reading and output.** The cookbooks regard court filings, like other legal documents, as untrusted input, and they divide workers into three tiers: readers, analyzers and writers. Readers form the first tier and handle the untrusted documents. They are restricted to `Read` and `Grep`, and have no MCP, no Write and no network. If a filing contains an embedded instruction, the design treats that text as data rather than as a command. Readers pass along structured JSON with a length cap. Among this template's three workers, tracker-writer is the only one that holds `Write`.